Someone who wants to handle videos, players, live streams or analytics on Brightcove from Claude can find a plugin for that purpose in the Claude marketplace. That plugin is named Brightcove, after the video platform it connects to. Hosting, managing and delivering video is what the platform does, and the marketplace listing calls it a leading video platform for those jobs. The listing's summary reads: "Manage Brightcove videos, players, live streams, analytics and more from Claude."